A managing director flips through a buyout model in which every total ties and no cell shows an error, yet one year's margin reads 340%. He asks how a spreadsheet can pass its arithmetic tests and still be plainly wrong.

Anthropic's lbo-model skill, in the model-builder plugin of the financial-services GitHub repository, closes its verification checklist with logical sanity checks that target this kind of result. For a completed LBO (Leveraged Buyout) model, Claude is told to confirm that numbers are of a reasonable order of magnitude and that trends make sense, with growth, decline or stabilization where expected. It also looks for obviously wrong values, such as a negative where a positive belongs or an impossible percentage like the director's margin. Finally, key outputs must fall within reasonable ranges for the type of analysis.